**How does a Java program read Claude's answer while it is still arriving?**

It needs a handle that delivers events, plus a scope that keeps the handle open during reading. With the Anthropic Java SDK, the scope is a try-with-resources statement and the handle has the type `StreamResponse<RawMessageStreamEvent>`. Calling `stream()` on the handle exposes the events. The call that produces the handle from a `MessageCreateParams` request is `client.messages().createStreaming(params)`.

```java
MessageAccumulator accumulator = MessageAccumulator.create();
try (StreamResponse<RawMessageStreamEvent> streamResponse = client.messages().createStreaming(params)) {
    streamResponse.stream().forEach(accumulator::accumulate);
}
Message message = accumulator.message(); // throws unless the stream was read to its end
```

This example hands each event to a `MessageAccumulator`, the helper that builds the final message.